`AnthropicReadOnlyAccess`, once attached to an IAM principal (the identity making a call), gives that principal both AWS STS permissions required by Claude Platform on AWS: `sts:GetWebIdentityToken` and `sts:TagGetWebIdentityToken`. The same holds for `AnthropicLimitedAccess` and `AnthropicFullAccess`. No caller is exempt from needing the two actions, and the authentication method makes no difference: SigV4 request signing and API keys both depend on them. The platform's gateway uses them to call STS as the principal and obtain a JWT that it forwards to Anthropic.